`request_host` and `status` are two fields in the `request completed` log lines written by `mcp-proxy`, the proxy of a Claude Enterprise MCP tunnel. `request_host` holds the connector's hostname, such as `docs.abc123.tunnel.anthropic.com` for the connector URL `https://docs.abc123.tunnel.anthropic.com/mcp`, so it tells you which line belongs to your connector. `status` holds the response of your MCP server. When verifying a Docker Compose install, match the hostname first and then read the status on that line.